Claude in Outlook, part of Claude for Microsoft 365, handles two email tasks. It triages incoming mail using context from the rest of the user's work. It also drafts replies, and those drafts reflect prior threads, calendar context and recent decisions. Claude for Outlook is installed as an add-in through its own listing.